**What happens if my assertion callback leaves `reuse` out of its reply? Self-hosted Claude Managed Agents, per-user gateway tokens.**

The server applies the default, `session`. With the `oauth_exchange` credential supplier, `reuse` says which sessions can use the token, and `session` restricts it to the session named in the callback request. That suits your case, where each token names one user. Stating it explicitly gives the same result:

```json
{ "assertion": "<signed JWT>", "reuse": "session" }
```

The other value, `deployment`, lets sessions share the token. Avoid it for per-user tokens: return `deployment` only when the token names your organization and no person.